Mei builds mobile apps and has never sent a single call to a language model. Her startup uses Google Cloud, and she wants a chat screen where Claude keeps up a back-and-forth exchange and sometimes returns data that her code can parse.

Her starting point is "Accessing Claude with the API", the first module of the Claude Academy course "Claude with Google Cloud's Vertex AI". It opens with accessing the API, Vertex AI setup and making a request, which match her first goal of getting any reply at all. The later lessons cover multi-turn conversations, system prompts, temperature, response streaming, controlling model output and structured data.

For the chat screen, the multi-turn conversations and response streaming lessons are the relevant ones. For parseable replies, Mei should look at controlling model output and structured data.